**Do all encrypted files come back with the same label answer in Inference hooks?**

They don't. In file frames from Inference hooks file checks (beta, Claude Enterprise), the value of `sensitivity_labels.type` depends on the file. An encrypted ZIP file normally gives `not_applicable`, the answer for kinds of file that Anthropic doesn't read Microsoft Purview labels from. A PDF that opens with no password normally gives `found`. The encrypted files that a deny on `unreadable` stops are newer Office files and PDFs that need a password or key, if they have no readable label.

So a rule on your AI security server that denies `unreadable` blocks only some encrypted uploads. The ZIP and the password-free PDF normally land in your other branches.